An allow rule broad enough to run any package, like `Bash(pnpm dlx *)`, may no longer settle whether a command runs. Writing an already ignored rule with a full path or a version, as in `/usr/bin/npm run:*`, does not get it honored either. The safety check decides those commands instead. This is how auto mode behaves in Claude Code from version 2.1.327, which extended the list of allow rules that mode disregards.